The head of a business unit gets the same question after every report: why did this number move? Writing the first answer eats her afternoon, yet she would not send leadership an explanation that nobody had checked.

Mercado Libre splits that job in two, according to Anthropic's case study on the Latin American e-commerce and financial technology company. Claude drafts the first explanations for why financial results moved. The business and finance teams then validate those drafts. The case study gives a reason this works there: Claude is grounded in Mercado Libre's business context. The practice grew out of the finance team's adoption of Claude Cowork, the first step in extending Claude beyond engineering. In this arrangement Claude supplies the starting draft, and people at Mercado Libre confirm it.